Finding skills at a path such as `/.well-known/skills` on a domain was the idea behind a URL-based discovery spec that someone at Cloudflare published roughly a month after the skills.sh registry launched. While the proposal advanced through the official spec progression, it gained an immediate implementation from Vercel's Andrew Qu. He was able to add it at once because he maintains a popular installer, `npx skills`.